Send, check the error, then read: a basic Claude API exchange in Go follows that order. The sending step produces a response and an error together, and the program stops on a non-nil error before it looks at the response. The Go SDK method behind that step is `client.Messages.New`, which receives `context.Background()` and an `anthropic.MessageNewParams` value.

```go
params := anthropic.MessageNewParams{
    Model:     "claude-sonnet-5-6",
    MaxTokens: 16000,
    Messages: []anthropic.MessageParam{
        anthropic.NewUserMessage(anthropic.NewTextBlock("Explain tides briefly.")),
    },
}
response, err := client.Messages.New(context.Background(), params)
if err != nil {
    log.Fatal(err)
}
```